**Where an agent's name, system prompt and archetype come from**

An agent's `name`, the heart of its `system` prompt and its archetype (customer-facing worker, product probe, research-analyst or ops chore) all derive from one open question. A suitable job involves genuine judgment plus tool use and relies on inputs the founder can supply. It may be a one-off, because whether it repeats matters only for cadence, which Q5 covers. The question, "Tell me about yourself and what you'd like to build", is Q1 of the launch-your-agent interview for Claude Managed Agents.